In Anthropic's claude-for-legal `ip-legal` plugin, the `ip-clause-review` skill tests how much an IP assignment actually covers. It asks whether the clause reaches all IP created in the course of the engagement, only IP related to the company's business, or only IP created using company resources. Narrow scope counts as a gap if the work product is expected to range broadly. The skill also looks at the pre-existing IP carveout: what the counterparty excludes from the assignment, and whether that list is specific or open-ended.